**Q: My agent has always rewritten its system prompt, swapped tools and deleted old turns as it goes. Is that still fine on Claude Fable 5.2?**

It now breaks things. Claude Fable 5.2 ties each `thinking` block to the `system` prompt, `tools` and messages before it, so editing any of them makes a request that returns the block fail with a 400 error by default.

Treat the history as append-only, meaning you add new messages and leave earlier content alone. Freeze `system` and `tools` when the session starts. Make instruction or tool changes during the session with mid-conversation `role: "system"` messages, on platforms that support them. Trim context on the server, through compaction or context editing, instead of cutting turns in your client. This applies when your own code builds the Messages API `messages` array.